The STDIO version probe in SEP-2575, a Final-status Model Context Protocol (MCP) proposal created on 2025-06-18, is for a client that supports both a new stateless version and a legacy version. It has three steps:

1. The client sends `server/discover` with the MCP Protocol Version `_meta` field set to its preferred new version.
2. If the server supports that version, or any new-style version the client also supports, the client uses the discovered version for subsequent requests.
3. If the server returns `Unsupported protocol version` or `Method not found`, the client falls back to its legacy version and performs the `initialize` handshake.